Time to first token (TTFT) on the Claude API is the interval between sending a request and the start of the response. The first token counts even when it is a thinking token rather than text a user can read. TTFT has two parts: a floor that depends on which model handles the request, and the time needed to read whatever portion of the prompt is not cached.